Demo data is available to people who want to try Motley, and connecting one's own database is the other route. A Motley account is the stated requirement for using Motley AI, the Claude marketplace plugin that queries business data through shared metric definitions. Its listing says: "A Motley account is required: connect your own database or try Motley with demo data."